**`group_by[]` on Get Skill Usage**

`group_by[]` breaks out the results of the Claude API's Get Skill Usage endpoint (Claude Enterprise plan, `read:analytics` scope) by one or more dimensions. The supported dimensions are `product`, `rbac_group_id` and `user_id`, with at most 100 entries; an unsupported dimension returns 400. Grouped rows carry the requested dimension values as additional fields, and they paginate through `next_page` in the same way as ungrouped responses.

```http
GET /v1/organizations/analytics/skills?date=2026-03-02&group_by[]=user_id
```